**Q: Say a restaurant looks promising in my Yelp plugin results and I want to see the menu or check when it closes. I assume I can jump to its full Yelp page from there?**

Yes, you can. The Yelp plugin for Claude lets you open business pages on Yelp when you want more than the search result shows. According to the plugin's listing in the Claude marketplace, those pages give you more detailed business information, reviews, hours, menus and photos. So for your two questions, the menu and the hours are both among the things the listing says you can find by opening the business page on Yelp.